A presentation's Microsoft Purview label result can arrive at an AI security server with none of the slides attached. In the beta file checks of Claude Enterprise Inference hooks, Anthropic does the label read itself, from the uploaded bytes, for PowerPoint, Word, Excel and PDF files, then puts the answer in the file frame describing the upload. If the server allows that presentation, its extracted text may still show up in a prompt frame as long as **Check prompts and tool calls** stays on. The switch that a label rule can leave at its default of off is **Send file content**.